`allowedProviders`, the managed list of services a machine may reach Claude through (Claude Code v2.1.285 or later), handles bad entries strictly. An entry that Claude Code doesn't recognize as a provider name is dropped and reported, and the rest of the list stays enforced. With an empty list, or a list in which every entry is unrecognized, Claude Code refuses every provider and doesn't start on the machine. Leaving the key unset is different, since any provider can then be used.